A hospital librarian is putting together a one-page guide to research tools for new residents. He sorts his guide by subject, and he wants to know how the Claude marketplace classifies its tool for searching biomedical articles so he can file it sensibly.

The tool is the PubMed plugin, which the marketplace describes as a "PubMed MCP server for searching biomedical literature and research articles." Its listing places it in six categories:

- Data
- Research
- Health and life sciences
- Medicine
- Papers and articles
- Reference docs

Two of these name subject fields, Health and life sciences and Medicine. The other four, Data, Research, Papers and articles, and Reference docs, are broader. The librarian can file the PubMed plugin under Medicine and cross-reference it under Research and under Papers and articles, matching the marketplace's own labels.